A product ID that no catalog or order tool has returned during the current session cannot be written to the cart. Likewise, any price, availability claim, product, or store term given to a customer has to come from a tool result within that conversation. Both restrictions are part of the shopping agent's design in the open-source Claude for commerce blueprint.